Not every session begins in the browser. Applications start them through the API of a self-hosted Claude Managed Agents server, and the server's web console can open those too, provided your role lets you see them. One created with the server API key, for instance, is visible only to administrators. To open such a session, select **Sessions** in the sidebar and then select the session.